**Q: Atomic Agents plugin for Claude: it checks your work against best practices, right?**

Yes. Best practice validation is one of three features named in the Claude marketplace listing for the Atomic Agents plugin, which is a development workflow for building AI agents with the Atomic Agents framework. The other two are guided workflows and progressive-disclosure skills. In the listing's own words, the plugin "features guided workflows, progressive-disclosure skills, and best practice validation." Validation also appears in the listing's short summary, which says the plugin "includes specialized tools and best practice validation." These three features come alongside the plugin's specialized agents for schema design, architecture planning, code review, and tool development.